For a conference talk, a developer wants to run one logic puzzle through as many Claude models as possible, each with an identical reasoning allowance. The choice is between the Claude API and Claude Platform on AWS.

The allowance is extended thinking, a legacy setting, and the Claude API lists the most models for it: five. Four overlap with Claude Platform on AWS, namely Claude Opus 4.5 and Claude Haiku 4.5 (available) plus Claude Opus 4.6 and Claude Sonnet 4.6 (deprecated). The fifth is Claude Mythos Preview, also available.

A Messages API call with the Python SDK looks like this:

```python
client = anthropic.Anthropic()

response = client.messages.create(
    model="claude-haiku-4-5",
    max_tokens=16000,
    thinking={"type": "enabled", "budget_tokens": 10000},
    messages=[{"role": "user", "content": "Solve this river-crossing puzzle."}],
)
```

Claude 4.7 and later models can't join the comparison, since they answer such requests with a 400 error.